A product manager's tool asks an agent to wrap its roadmap proposal in markers. When the markers are absent, the tool discards a long, useful answer. Her teammate suggests saving whatever arrives, but that could store a one-line remark as the roadmap.

The Claude Cookbook chief of staff notebook takes a middle route for Claude Agent SDK plan mode (`permission_mode="plan"`, planning without executing). It looks for `<plan>` XML tags first. If none are found, it uses the raw content directly, but only when that content is substantial: more than 500 characters. In its Python helper for captured Write tool calls, `min_fallback_length` defaults to 500:

```python
if content and len(content.strip()) > min_fallback_length:
    return content.strip(), "Write tool capture (no XML tags)"
```

This threshold prevents empty plan files while preserving partial information. Untagged content of 500 characters or fewer is not accepted as a plan.